**`client.messages.create` on a federated Python client**

`client.messages.create` sends a request to the Claude API once `client`, an `anthropic.Anthropic` instance in the Python SDK, has been built with `WorkloadIdentityCredentials` for Workload Identity Federation. This call asks `claude-opus-5-6` for up to 1024 tokens:

```python
message = client.messages.create(
    model="claude-opus-5-6",
    max_tokens=1024,
    messages=[{"role": "user", "content": "Hello from AWS"}],
)
print(next(block.text for block in message.content if block.type == "text"))
```

The final line walks `message.content` and prints the text of the first block whose `type` is `"text"`.